**Worked example: assembling an allowlisted MCP request piece by piece in Go**

A support dashboard needs Claude to search tickets on an MCP (Model Context Protocol) server, with the server's other tools disabled. The Claude API's MCP connector, which is in beta, handles this. The example uses the Anthropic Go SDK and `claude-opus-5-6`.

The toolset comes first. `anthropic.BetaMCPToolsetParam` has three fields to fill here: `MCPServerName` chooses the server, `DefaultConfig` sets the default for its tools, and `Configs` maps individual tool names to their own settings. Turning the default off and one tool on produces allowlist mode.

```go
toolset := &anthropic.BetaMCPToolsetParam{
    MCPServerName: "my-server",
    DefaultConfig: anthropic.BetaMCPToolDefaultConfigParam{Enabled: anthropic.Bool(false)},
    Configs: map[string]anthropic.BetaMCPToolConfigParam{
        "search_tickets": {Enabled: anthropic.Bool(true)},
    },
}
```

Next, the toolset is wrapped in the `OfMCPToolset` variant of `anthropic.BetaToolUnionParam` and sent along with the server definition and the beta constant.

```go
response, err := client.Beta.Messages.New(ctx, anthropic.BetaMessageNewParams{
    Model:     "claude-opus-5-6",
    MaxTokens: 16000,
    Betas:     []anthropic.AnthropicBeta{anthropic.AnthropicBetaMCPClient2025_11_20},
    MCPServers: []anthropic.BetaRequestMCPServerURLDefinitionParam{
        {URL: "https://mcp.example.com/mcp", Name: "my-server"},
    },
    Tools: []anthropic.BetaToolUnionParam{{OfMCPToolset: toolset}},
    Messages: []anthropic.BetaMessageParam{
        anthropic.NewBetaUserMessage(anthropic.NewBetaTextBlock("List my open tickets")),
    },
})
if err != nil {
    log.Fatal(err)
}
```

Last, the dashboard inspects the MCP activity. Calls show up as `BetaMCPToolUseBlock` and outcomes as `BetaMCPToolResultBlock`.

```go
for _, block := range response.Content {
    switch b := block.AsAny().(type) {
    case anthropic.BetaMCPToolUseBlock:
        fmt.Println("call:", b.ServerName, b.Name, b.Input)
    case anthropic.BetaMCPToolResultBlock:
        fmt.Println("result:", b.IsError, b.JSON.Content.Raw())
    }
}
```

The `call:` line shows the server, the tool and the input. The `result:` line shows the error flag and the raw content. To permit another tool later, add one more `Enabled: anthropic.Bool(true)` entry to `Configs` and leave `DefaultConfig` disabled.